To see each OpenTelemetry span from Anthropic PHP SDK calls to the Claude API printed in your console, assemble a tracer provider from three classes under `OpenTelemetry\SDK\Trace`. The outermost is `TracerProvider`, which receives a `SimpleSpanProcessor`, which in turn receives the exporter returned by calling `create()` on a `ConsoleSpanExporterFactory`.

```php
use OpenTelemetry\SDK\Trace\TracerProvider;
use OpenTelemetry\SDK\Trace\SpanProcessor\SimpleSpanProcessor;
use OpenTelemetry\SDK\Trace\SpanExporter\ConsoleSpanExporterFactory;

$exporter = (new ConsoleSpanExporterFactory())->create();
$tracerProvider = new TracerProvider(new SimpleSpanProcessor($exporter));
```